**`inferenceCredentialHelperTtlSec` at 120 seconds or less**

`inferenceCredentialHelperTtlSec`, the cache time for credential helper output in Claude Desktop on 3P, changes the refresh behavior when it is 120 or lower. At those values the app skips the expiry check that it normally makes before each turn. The helper, the executable in `inferenceCredentialHelper` that prints an inference token, then re-runs at the next session start, or mid-session when the provider rejects the credential. This configuration has that effect:

```json
{
  "inferenceCredentialHelper": "/opt/corp/bin/corp-cred-helper",
  "inferenceCredentialHelperTtlSec": 120
}
```

Setting `inferenceCredentialHelperSilentRefreshEnabled` to `false` turns off the mid-session re-run.